**Domain** and **Ports (optional)** are the fields that set which host and ports a domain block covers in Claude Tag (Claude in Slack). A domain block stops sandbox requests sent through Agent Proxy. **Domain** takes the hostname to block, and a wildcard such as `*.example.com` covers subdomains but not `example.com` itself. **Ports (optional)** takes the ports to block, and leaving it empty blocks every port.